**What exactly gets compared for a file I reference by link: the link text or the file? I'm picking up a saved Claude Fable 5.1 conversation, and the signature on the link has long since lapsed.**

The Claude API compares the bytes that it fetched from the URL. On models with preserved thinking, Claude Fable 5.1 among them, a change to earlier content can invalidate later thinking and fail the prefix check, but a newly signed URL pointing at the same unchanged file is fine. Generate a fresh link and carry on. The risk runs in the other direction: a URL that stays the same while the file behind it gets replaced. When hosted content can change, skip the URL and send a `file_id` or base64 data from the first request onward.